**How Enterprise Frontier Safeguards (EFS) stores data**

Enterprise Frontier Safeguards (EFS) works by storing data in cloud infrastructure controlled by the customer. Anthropic, the company that offers EFS, does not control the infrastructure where that data is held. This storage arrangement is how Anthropic explains the workings of an offering that combines zero data retention (ZDR) with safeguards for detecting misuse.